**Q: We need to review a huge pile of unrelated documents, far more than fits in one context window. Which way round should two Claude models be arranged?**

Put the frontier model in charge. In the orchestrator strategy on the Claude Platform, the frontier model runs the loop: it plans, dispatches the pieces and synthesizes the results, while delegating the bulk work to other models.

This arrangement fits work that fans out across files, documents or cases that are truly independent of each other, especially when there is more than one context window of it. The frontier model's cost scales with how hard the pieces are to coordinate.

The advisor strategy has the opposite control flow. There a smaller model runs the loop and consults the frontier model on demand, which suits serial work that is hard only in spots.